Ingrid is writing tests for a service that reads an agent's saved notes on Amazon Bedrock. She needs a fake reply for her test suite and has been guessing at field names.

The Claude API's Retrieve a Memory endpoint on Amazon Bedrock returns one memory, a text document in a memory store. Its example request sends `anthropic-beta: managed-agents-2026-04-01`, and the example 200 response has ten fields:

```json
{
  "id": "id",
  "content_sha256": "content_sha256",
  "content_size_bytes": 0,
  "created_at": "2019-12-27T18:11:19.117Z",
  "memory_store_id": "memory_store_id",
  "memory_version_id": "memory_version_id",
  "path": "path",
  "type": "memory",
  "updated_at": "2019-12-27T18:11:19.117Z",
  "content": "content"
}
```

Ingrid can copy this shape as her fixture, keeping `type` set to `"memory"`. A second fixture with `content` set to `null` covers responses that use `view=basic`, where `content_size_bytes` and `content_sha256` are still set.